**Can't a startup wait until it reaches real scale before doing a security and compliance review?**

Anthropic's Founder's Playbook advises the opposite order: do a systematic security and compliance review before production scale arrives, not after. Its reasoning is that compliance requirements which didn't apply to a prototype do apply as soon as a startup is handling customer data, processing payments or selling into regulated industries. The playbook is also firm about the findings. Whatever the review turns up should be handled as "a required remediation—not a suggestion—before the next wave of users arrives." It lists security and compliance no longer being deferrable among its Launch stage failure modes.